# Anthropic's Sales Plugin Before and After Version 2.0

The Sales plugin in the GitHub repository anthropics/knowledge-work-plugins changed in size and in the output of two skills at version 2.0.

| Aspect | Earlier | Version 2.0 |
|---|---|---|
| Number of skills | 9 | 36 |
| `create-an-asset` output | Landing pages or interactive demos | Customer decks, one-pagers and leave-behinds built from account data |
| `forecast` output | Best, likely and worst scenarios | A commit, best-case and pipeline narrative |

**Names that carried over.** Nine existing skill names still work, rebuilt on the new skills: `account-research`, `call-summary`, `forecast`, `call-prep`, `daily-briefing`, `draft-outreach`, `pipeline-review`, `competitive-intelligence` and `create-an-asset`. Two of the nine, `create-an-asset` and `forecast`, behave differently, as the table shows. A seller who used `create-an-asset` for a landing page now gets a deck, one-pager or leave-behind, which the plugin's README describes as having no made-up numbers.

**What was added.** The new skills handle deal reviews, close plans, stakeholder maps, renewals, customer health, lead routing, CRM updates, meeting booking, inbox sweeps and team pipeline views.

**How version 2.0 fits different tools.** Skills take their stages and fields from the user's own CRM (customer relationship management system) instead of assuming one vendor's setup. A team on Outlook and Teams gets the same behavior as a team on Gmail and Slack. There is no settings file to prepare, and a skill that cannot find a piece of information asks for it once.